**Q: `ProxyCommand` calls `ssh`. Does Claude Desktop block forwarding on that hop too?**

No. Claude Desktop keeps settings such as `ForwardAgent`, `ForwardX11`, `LocalForward`, `RemoteForward`, and `DynamicForward` off on its own connection to the remote machine in an SSH session. A `ProxyCommand` that runs `ssh` is one of the exceptions: that `ssh` can forward whatever the user's SSH config sets for the host that it signs in to.

If you don't want that forwarding, find the host that the proxy's `ssh` logs in to and remove the forwarding settings for that host from the user's SSH config.